**Briefing: in-depth pages under the content-creation skill**

**Subject.** The content-creation skill in Anthropic's marketing plugin (knowledge-work-plugins repository on GitHub) includes advice on thorough, search-oriented content and on where such content should send its readers.

**Depth.** Writers are told to aim for comprehensive coverage of a topic. The skill's stated reason is that search engines reward depth. One route to fuller coverage is answering related questions, and it names "People Also Ask" as a place to check for ideas.

**Upkeep.** Publication does not end the work. Content that performs well should be updated and refreshed regularly.

**Format.** The skill wants content structured for featured snippets, and it names three forms that serve the purpose: definition paragraphs, numbered lists and tables.

**Links.** Its on-page SEO (search engine optimization) checklist sets two counts. A page links internally 2-3 times, to related content on the same site. It links externally 1-2 times, and those links go to authoritative sources.

**Calls to action.** A call to action (CTA) is the prompt that tells the reader what to do next. Two of the skill's placement rules bear on in-depth content. A CTA may appear in-line, within the text, on the condition that it is contextually relevant; the example given is the mention of a related guide. On long-form pages, the primary CTA is repeated at the bottom.